**Lookup by file type: which pre-installed tool opens it?**

An agent in Claude Managed Agents (beta) often receives a folder of mixed files. This table maps each kind of file to software that is already present in a cloud sandbox, the isolated Linux container behind a `cloud` environment. Self-hosted sandboxes contain only what your worker provides.

| What arrived | What to use |
| --- | --- |
| Spreadsheet, Word file or slide deck | Headless LibreOffice to convert; openpyxl, python-docx or python-pptx from Python |
| Document to move into another format | `pandoc` |
| PDF | Poppler utilities (`pdftotext`, `pdftoppm`), `qpdf`, or the pypdf library |
| TeX manuscript | TeX Live: `pdflatex`, `xelatex`, `latexmk` |
| Audio or video | `ffmpeg` |
| Photo or graphic | ImageMagick: `convert`, `identify` |
| Image containing text | `tesseract` |
| JSON or YAML | `jq`, `yq` |
| Archive | `tar`, `zip`, `unzip` |
| Log or plain text | `sed`, `awk`, `grep`, and `rg` (ripgrep) for fast search |
| Two revisions, or a patch file | `diff`, `patch` |
| File at a URL | `curl`, `wget` |
| Repository | `git` |

Two rows carry conditions. The Python libraries in the table (openpyxl, python-docx, python-pptx and pypdf) are installed only for the default `python3` interpreter, so a script launched with `python3.12` will not find them pre-installed. For optical character recognition, `tesseract` comes with English language data.

Three further tools apply to any file type. `vim` and `nano` are the text editors, and `tmux` is the terminal multiplexer, a program that manages several terminals at once.